When a consultant at Gareth's architecture firm books leave, he wants the staff calendar tool to check that person's away reply in Zoom Mail and change it if needed. Zoom Mail calls this the mailbox vacation response setting.

According to the granular scopes reference in the Zoom plugin for Claude, part of Anthropic's knowledge-work-plugins repository, the Zoom Mail Settings group has two endpoints for it. Each lists a granular OAuth scope, the permission string for that endpoint, along with an `:admin` variant:

| Endpoint | Scopes |
|---|---|
| Get mailbox vacation response setting | `email:read:setting_vacation`, `email:read:setting_vacation:admin` |
| Update mailbox vacation response setting | `email:update:setting_vacation`, `email:update:setting_vacation:admin` |

Reading and updating have separate scopes. Gareth's tool does both, so both rows apply to it, while a tool that only displays the setting would be concerned with the `read` row.